Volunteers translating a museum's audio-guide scripts grew tired of clicking approve on every step their agent took. The developer still wants someone to confirm each shell command before it executes.

Permission policies in Claude Managed Agents (beta, header `managed-agents-2026-04-01`) can express this in the `tools` configuration. Give the agent toolset a default of `always_allow`, under which calls run without a check, and then override `bash` with `always_ask`, under which each call waits for approval:

```python
tools = [
    {
        "type": "agent_toolset_20260401",
        "default_config": {
            "permission_policy": {"type": "always_allow"},
        },
        "configs": [
            {
                "name": "bash",
                "permission_policy": {"type": "always_ask"},
            },
        ],
    },
]
```

Pass this list as `tools` when creating the agent with the Python SDK. The full toolset stays usable, and only bash commands need confirmation. If you apply the change by updating an existing agent, it reaches sessions created afterward, while running sessions keep the toolset configuration they were created with.